`metadata` in an Inference hooks frame is an object held in reserve for extensions, with strings for both keys and values. Anthropic sends it empty today:

```json
{ "metadata": {} }
```

The AI security server, the HTTPS service that gives verdicts for a Claude Enterprise organization, should require nothing from this object. It should keep working if the field is absent, if it is present, and if keys appear that the server has never seen.